`data_refreshed_at`, a top-level field of the legacy Claude Enterprise report `GET /v1/organizations/analytics/cost_report` (scope `read:analytics`), is the RFC 3339 timestamp of the newest data refresh that the request reads. It is determined when the first page is served, and later pages return the same value unless the first page returned null. A null means that no export yet covers any part of the requested range, and every bucket's `results` list is then empty. Buckets beyond this timestamp are incomplete, so set `ending_at` to this value or earlier for stable results.